**Q: Do I feed the string "auto" into `BetaManagedAgentsAutoPolicy`'s builder somewhere? Claude Managed Agents, Java.**

There is nothing to feed it. `BetaManagedAgentsAutoPolicy.builder().build()` takes no arguments. What matters is where the built object goes. Hand it to `.permissionPolicy(...)` on `BetaManagedAgentsAgentToolsetDefaultConfigParams.builder()`, and that config becomes the default for the agent toolset:

```java
BetaManagedAgentsAgentToolset20260401Params.builder()
    .defaultConfig(BetaManagedAgentsAgentToolsetDefaultConfigParams.builder()
        .permissionPolicy(BetaManagedAgentsAutoPolicy.builder().build())
        .build())
    .addConfig(BetaManagedAgentsWebFetchToolConfigParams.builder().enabled(false).build())
    .addConfig(BetaManagedAgentsWebSearchToolConfigParams.builder().enabled(false).build())
    .build()
```

This requires Java SDK 2.63.0 or newer. Once the policy is set, a tool call can pause for approval, and your event-streaming loop answers it. Reply `deny` when nobody is watching the run, and never reply `allow` to every pause.